Which setting is right for a tool that grades short essays for a test-prep company? Its developer timed one setting on Monday morning and another on Monday night, and the night run won easily. That comparison is unreliable, because seconds on the Claude API depend on traffic load, time of day and the network as well as on the model and the workload. The setting in question is effort, which governs how many tokens Claude spends, and the right level is found with a sweep: running the same eval, a scored set of sample essays, at each level. For timing, the levels should be interleaved. The developer sends an essay at the first level, then at the second, then at the third, and repeats, instead of finishing one level before starting the next. Every level then meets similar conditions.